Minimum SDK versions apply to message threads, the beta feature that lets the Claude Messages API keep a conversation briefly on the server. These releases, and later ones, include the thread helper, the `thread` request parameter and the tool runner's `thread` option:

| SDK | First release |
| --- | --- |
| C# `Anthropic` | 13.2.0 |
| Java | 3.2.0 |
| Python `anthropic` | 2.2.0 |
| Ruby | 2.2.0 |
| Go `github.com/anthropics/anthropic-sdk-go/v2` | v2.2.0 |
| TypeScript `@anthropic-ai/sdk` | 1.2.0 |
| PHP | 1.2.0 |

Rust differs: its SDK accepts the `thread` parameter and ships no helper.